Printed pages covered a desk at a fitness-app company in July 2024. A developer had written three prompts for post-run coaching tips (one stern, one cheerful, one purely factual) and had printed Claude's replies to each so that the head coach could lay them next to each other and pick a voice.

The Developer Console already offered that view. Its output comparison mode, added on July 9, 2024, let a developer compare the outputs from different prompts side by side. That matched the decision at hand, since the thing being varied was the prompt and the thing being judged was what Claude wrote in response.

Using the output comparison mode in the Developer Console, the developer could show the coach the results of the competing coaching prompts next to each other on screen and skip the printer.